Someone with no finance training should be able to follow every sentence that describes a prospect in a sales briefing from the S&P Global plugin. Meeting that bar means dropping investor vocabulary for everyday words: "monetizes" gives way to "sells", and "top-line CAGR" gives way to "yearly revenue". The tear-sheet skill sets this no-jargon requirement for the Company Overview of its Sales / Business Development tear sheet, which is written as prose paragraphs.